**Which Asana account should Claude's token come from?**

*Setting up Asana for Claude Tag. Can I just generate a token from my own Asana login? Does the answer change with our Asana plan?*

Generate it from a dedicated Asana seat that exists for Claude, not from your own login. That advice holds on every Asana plan. Create a personal access token from that seat, and limit the seat to just the projects and teams Claude needs to work in. If Claude only has to file tasks for your design team's projects, for instance, those are the only ones the seat should be able to see. Asana explains how to create the token at https://developers.asana.com/docs/personal-access-token.